**Coordinating a large job from a single conversation**

Some efforts, such as a broad migration, are too big for one Claude Code cloud session and call for a number of them. You could launch each from the Claude Desktop Code tab by choosing an environment under **Cloud**, but you can also talk to Claude in one conversation and let it do the launching and the tracking. The feature meant for a single body of work spread over many cloud sessions is called a project.